**Claude Opus 5.6 as the destination of a model switch**

Claude Opus 5.6 can pick up reasoning that certain other models produced earlier in a Messages API conversation. Carryover works from Claude Opus 5.5, Claude Sonnet 5.6 and Claude Haiku 5.5, plus earlier models in the Opus, Sonnet and Haiku classes. The Claude Fable and Claude Mythos families are narrower: only Claude Fable 5.2 and Claude Mythos 5.2 qualify. Thinking blocks that Claude Opus 5.6 can't read are dropped by the API without billing, so the full history should still be sent.